Midway through a Claude Managed Agents (beta) session, the agent may need a log file that was not mounted at creation. The Go program uploads the log, takes the resulting file ID and attaches it to the open session. In the Anthropic Go SDK the upload is `client.Beta.Files.Upload`, and the attaching call, which returns the created resource plus an error, is `client.Beta.Sessions.Resources.Add`.

```go
file, err := client.Beta.Files.Upload(ctx, anthropic.BetaFileUploadParams{File: logFile})
if err != nil {
    panic(err)
}
resource, err := client.Beta.Sessions.Resources.Add(ctx, session.ID, anthropic.BetaSessionResourceAddParams{
    BetaManagedAgentsFileResourceParams: anthropic.BetaManagedAgentsFileResourceParams{FileID: file.ID},
})
if err != nil {
    panic(err)
}
fmt.Println(resource.ID)
```